Medical training, electronics repair, computer science education, interactive play, home repair and factory maintenance were the problems tackled by the winners of one virtual Claude Code hackathon. The top three prizes went, in order, to Bedirhan Keskin for Medkit, Alexis Chapellier for Wrench Board and Paula Vásquez-Henríquez for Maieutic. Anthropic talked with the winners about their work in an article dated June 15, 2026. The event was called Built with Opus 4.7.